Usage data for Claude Platform on AWS can take a few minutes to appear in the Claude Console. Because of that delay, the Usage page may show no data right after a first API call. An empty page at that point is expected behavior, and checking again a few minutes later is the sensible step.